**I assumed Claude only gives chat replies, so I've been pasting its financial analysis into my own documents. Can it produce the finished thing?**

Yes. In Claude's three-phase financial analysis workflow (Retrieve, Analyze, Create), the final Create phase is where Claude generates professional deliverables. These include investment memos, presentations, financial models and interactive dashboards.

The point of this phase is to package your analysis into formats suited to decision-making and communication. For example, after retrieving and analyzing the data, you can ask Claude for a 2-page investment memo formatted as a Word document, a 6-slide PowerPoint presentation comparing companies in a sector, or an interactive dashboard for a quarterly portfolio review.